# How to debug a Zoom Meeting SDK web join that times out or is blocked

These steps come from the reference "Web: Joining Meeting Timeout / Browser Restriction", part of the Zoom plugin for Claude, a partner-built plugin in Anthropic's knowledge-work-plugins GitHub repository. Use them when a web app built on the Zoom Meeting SDK shows an error such as "Joining meeting timeout", "Your network connection has timed out" or "Your organization has disabled access to Zoom from the browser". According to the reference, these are messages that forum threads often report.

**Step 1: Change networks.** Attempt the join from a different network, for example a hotspot. The stated purpose is to isolate policy blocks quickly.

**Step 2: Turn off blockers.** Disable ad blockers and privacy extensions for the site.

**Step 3: Inspect the requests.** Open the Network tab in the browser's DevTools and confirm that both the page and the SDK assets load without 4xx or 5xx errors. Those two ranges are the HTTP status codes for client errors and server errors.

**Step 4: Ask about the allowlist.** This step is conditional and applies only in an enterprise environment. There, request the organization's allowlist policy for Zoom web traffic.

In the reference's order, the network switch comes first and the request to the organization comes last. The first three steps are things to try or check from the browser and device, while the fourth is a question to put to the organization.